Thousands of customer reviews arrive each night at a restaurant-analytics company, and its developer has been picking a Claude model by habit: always the one used last time. The monthly bill and the dashboard's wait times suggest that a more deliberate method is overdue.

Claude Platform's guide "Choosing the right model" explains how to weigh three factors: capabilities, speed, and cost. It is at https://platform.claude.com/docs/en/about-claude/models/choosing-a-model.

The lineup shows why the trade-off matters. Per million input and output tokens, Claude Fable 5.2 costs $8 / $40 and Claude Opus 5.6 costs $4 / $20, both with moderate comparative latency. Claude Sonnet 5.6 is fast at $2 / $10, and Claude Haiku 5.5 is fastest, from $0.10 / $0.50. Claude Opus 5.6 is the model to start with for most workloads; the guide helps the developer weigh it against the others for review analysis.